**Two opening lines for an agent that wakes up with no history**

A ski-resort operator keeps the lift-status app in one folder beside several unrelated projects. Claude builds the app over many sessions, each in a new context window. The developer wants it to stay inside that folder and to confirm the app still works before adding anything.

When a Claude task restarts in a fresh context window, the prompt should be prescriptive about how to begin. One instruction sets the scope of file access:

```text
Call pwd; you can only read and write files in this directory.
```

A second holds back new work until a basic check is finished:

```text
Manually run through a fundamental integration test before moving on to implementing new features.
```

For the lift-status app, that test might be loading the main page and confirming a lift's status appears. Both lines go into the prompt that starts each fresh window.